# Comparison: three Claude features announced for Pro, Max, and Ultra

The claude.com changelog page for Buddy in Claude Code listed three features for the same set of plans: Pro, Max, and Ultra. They differ in where they are used and in how Anthropic described their availability.

| Feature | Where it is used | Availability as announced |
|---|---|---|
| Buddy | Claude Code | Pro, Max, and Ultra accounts, through January 3 |
| Moving one's own chats | Into the user's private projects | Beta on Pro, Max, and Ultra plans |
| Personal Home Screen widget | Claude app for iPhone, iPad, and Android | Beta on Pro, Max, and Ultra plans |

**How availability was described.** Anthropic labeled the chat-moving feature and the Home Screen widget as betas. For Buddy the changelog used the phrase "now hatching" and set a closing date, written as "through Jan 3."

**How a user begins.** Buddy starts with a typed command. In Claude Code, the user enters:

```
/buddy
```

The widget begins differently: a user of the mobile app asks Claude for a personal Home Screen widget.

**A contrast in plans.** Some updates on that changelog page were aimed at other plans. Salesforce in Claude was announced as generally available on Team and Enterprise plans, with new skills for Marketing, Revenue Cloud, and B2B Commerce. The Buddy announcement named Pro, Max, and Ultra accounts, so the plans named for Buddy and the plans named for Salesforce in Claude did not overlap.